Whether an application repeatedly sends identical content to Claude decides whether it can get faster and cheaper requests through reuse. If it does, as when one long text appears in request after request, those requests to the Claude API run more quickly and the repeated, cached part is billed at a lower cost. If it does not, there is no gain to be had. The feature offering this conditional speed and cost advantage is prompt caching.